**The `product-brainstorming` skill**

`product-brainstorming` is one of the seven skills in Anthropic's Product Management plugin from the knowledge-work-plugins repository. It covers four brainstorming modes: problem exploration, solution ideation, assumption testing, and strategy. Beyond the modes, the skill includes product management (PM) frameworks, session structure, and thinking partner behaviors. The plugin also offers a `/brainstorm` slash command for brainstorming sessions.